**`mcpdo auth/show`**

`mcpdo auth/show <url-or-name>` summarizes a stored access token without printing the token itself. For a JWT it displays the decoded claims: issuer, audience, subject, client, scopes, and issued-at and expiry relative to now. The signature is not verified. For an opaque token it displays the `scope` and `expires_in` values from the token response.

```bash
mcpdo auth/show my-server
```

The command is part of `mcpdo`, the experimental MCP Inspector connection client.